A Claude Managed Agents client that waits for `session.status_idle` before looking for tool calls to approve can miss its cue. In some sessions a call marked `evaluated_permission === 'ask'` is held by itself, and no idle event necessarily follows. Reacting to the tool-use event directly and answering with `user.tool_confirmation` avoids depending on the idle. This single-call waiting is how async tools behave.